**Q: Can I watch an MCP Inspector load test while it runs from the command line, without messing up the JSON I'm piping out?**

Yes. A progress line goes to stderr every `--load-progress` seconds (default `5`) and never reaches stdout, so piped output stays clean. It looks like this:

```
[load 12.0s] 1234 calls (1230 ok, 4 failed), 102.3/s, p50 12.1 / p99 40.2 ms
```

The call counts are totals so far. The completion rate, and the p50 and p99 of the successful calls, cover the last interval. The line is prefixed `warm-up` during a warm-up and `stage N` in a stepped run. Pass `--quiet` to turn it off.